Picture the third turn of a Claude API conversation with thinking and tools, on a model that strips previous thinking blocks (Claude Haiku 4.5 is one). The input already holds the tools, two user messages, two text responses, a tool use request and a tool result. Claude starts thinking, runs out of space, and never reaches its text response. The cause is the context window limit, 1M or 200k tokens by model, which covers generated output as well as input.